After updating Claude Code, Adaeze found that her morning startup script had stopped working. It used to leave her machine ready for sessions from her phone, and now it ends with an error. The script's last line reads:

```bash
claude remote-control --sandbox
```

The flag is the problem. The `--sandbox` and `--no-sandbox` flags of the Remote Control server were removed in Claude Code v2.1.300, and passing either one makes the server exit with an error instead of starting. She deletes the flag from the script:

```bash
claude remote-control
```

She can still sandbox the sessions that the server starts by turning on sandboxing in a settings file. Remote Control, which connects claude.ai/code or the Claude mobile app to Claude Code running locally, is available on Pro, Max, Ultra, Team, and Enterprise plans.